Minutes, rather than hours or even days, is how long T-Mobile says it needs to trace an issue through a transaction flow using Claude and AI. Before the company worked with Claude, the job commonly meant going by hand through logs, systems and transactions. This comparison, quoted in Anthropic's article of December 17, 2026, came from T-Mobile Chief Information Officer Jeff Simon.